**My own `user.define_outcome` event just showed up on the Claude Managed Agents event stream, with fields I never sent. Did I submit it twice?**

You didn't. That is the expected echo. After you send `user.define_outcome` (the event that gives a Managed Agents session its task and grading rubric), it comes back on the session's event stream with two values assigned by the server: `outcome_id` and `processed_at`. Neither is something you supply. The `outcome_id` is useful to keep, because the grader's events, `span.outcome_evaluation_start`, `span.outcome_evaluation_ongoing` and `span.outcome_evaluation_end`, all carry an `outcome_id`, which lets you match them to the outcome you defined in this beta API.